# Frontend and backend test verification compared: riv2025-long-horizon-coding-agent-demo

Two bodies of code are involved when tests are verified in anthropics/riv2025-long-horizon-coding-agent-demo, Anthropic's archived AWS re:Invent 2025 demo of an autonomous coding agent. The *harness* is the repository's own codebase, the system that runs the agent. The *generated app* is the code that the agent writes, called Canopy, and it lives on the `agent-runtime` branch. The agent tracks Canopy's test results in `tests.json`, while the harness controls when a result may be marked as passing.

According to the repository's ONBOARDING.md, that control is enforced by `_validate_test_result_modification()` in `src/security.py`. The required evidence differs by kind of test.

| | Frontend test | Backend test |
|---|---|---|
| What the agent runs | Playwright | `backend-verify.cjs` |
| First file | `screenshots/test-id.png` | `screenshots/test-id-result.txt` |
| Second file | `screenshots/test-id-console.txt` | `screenshots/test-id-console.txt` |
| Files to `Read` before marking a pass | Both | Both |

For a frontend test, Playwright saves a screenshot and a console file. Running the test is not enough: the agent must `Read` both files, and only then can it mark the test as passing in `tests.json`.

For a backend test, a result file takes the place of the screenshot. `backend-verify.cjs` writes `screenshots/test-id-result.txt`, which must contain both of these strings:

```
VERIFIED_BY: backend-verify.cjs
RESULT: PASS
```

The script also writes `screenshots/test-id-console.txt`. As with the frontend, the agent must `Read` the pair before it can record a pass. The console file and the reading requirement are common to both paths, and the required text applies to the backend result file.